Claude Fable 5.2, Claude Fable 5.1 and Claude Fable 5, along with Claude Mythos 5.2, Claude Mythos 5.1 and Claude Mythos 5, support on-demand compaction on Claude Models on Google Cloud (Anthropic managed and Google managed) and on Microsoft Foundry (hosted on Anthropic). On-demand compaction is the Messages API beta in which a request with the `compaction` parameter returns a signed summary block in place of a reply. Claude Mythos Preview does not appear among the supported models on these three platforms.